**Decision guide: where to try Claude, where to study it, and when to split a prompt**

Three questions come up early for developers new to Claude. The answers here come from reference answers in the evaluation set of the Claude Cookbook guide on retrieval augmented generation, dated July 2, 2024, so the tool names reflect that date.

**You want to experiment with Claude directly.** Two ways were listed: claude.ai and the web Console. The reference answer named only these two.

**You want to learn interactively what Claude can do.** Two resources were listed for this as well. The first was the Claude Cookbooks, a set of interactive Jupyter notebooks. The second was the Developer Console, which included a prompt generator tool.

**Your experiments show errors on a complex, multi-part task.** The technique to try is prompt chaining, which means dividing the task into smaller subtasks and handling each one with its own prompt. The reference answers, which were written about Claude generally rather than one model version, gave this reason: each subtask receives Claude's full attention, so the result has fewer errors than a single prompt asking for everything at once. Both accuracy and consistency improve. As an illustration, a request to read a report, extract its figures and draft a summary could become three linked prompts.

| Need | Choice, as of July 2024 |
|---|---|
| Experiment with Claude | claude.ai or the web Console |
| Learn from notebooks | Claude Cookbooks (Jupyter) |
| Use a prompt generator | Developer Console |
| Reduce errors on a complex task | Chained prompts |